A Code session in Claude Desktop can read material that tries to direct Claude into the user's other files. The defense is to restrict reads to the working directories: the folder the session runs in, plus the allowed roots from `allowedWorkspaceFolders` when some are set. This safeguard targets steering content, and it is not a barrier against the user themselves. Administrators turn it on with `blockReadsOutsideWorkingDirectories`.